**A coworker mentioned that our Claude Enterprise setup might get something called "Auto." I'm fairly new to all this. What does it actually do?**

Auto is a model router, a feature that makes a selection a person would otherwise make in the model picker. It decides two things for each new chat in the unified Claude experience: which Claude model answers, and what effort level that model uses. Anthropic announced Auto in beta on December 14, 2026, for Claude Enterprise. Whether it shows up for you depends on your organization being eligible, since some are not, and on an admin turning it on.